**I thought all of Claude Code's Ctrl+X shortcuts lived in the chat input. Are there more elsewhere?**

There are. Besides `Chat`, five contexts (the areas where a binding applies) define default chords on the `ctrl+x` prefix:

- `Task`, for a task running in the foreground, has `ctrl+x ctrl+b`.
- `PermissionPrompt` has `ctrl+x r` (v2.1.335 or later), `ctrl+x ctrl+r` (v2.1.337 or later), and `ctrl+x y` and `ctrl+x o` (v2.1.345 or later).
- `DiffPanel`, active while the diff panel is open, has `ctrl+x b` (v2.1.260 or later).
- `Pane`, for a focused pane drawn by a mod, has `ctrl+x left`, `ctrl+x right`, `ctrl+x up`, `ctrl+x down` and `ctrl+x x`.
- `PaneField`, for a focused field in such a pane, has `ctrl+x x`.

To unbind one, set it to `null` in its own context's block in `~/.claude/keybindings.json`.